**DATE_MISMATCH, MISSING_IN_QB and UNMATCHED_DEPOSIT**

These are the three flags that the month-end-prep skill in Anthropic's Small Business plugin puts on items left unreconciled between payment processors and QuickBooks (QB). DATE_MISMATCH means only the date disagrees, MISSING_IN_QB means a processor deposit found no match, and UNMATCHED_DEPOSIT means a QB deposit has no processor record.

```
elif abs(QB.amount - processor.net_amount) < USD 0.50 (date mismatch only):
    flag as DATE_MISMATCH (usually a timing difference — low priority)
elif processor deposit not matched at all:
    flag as MISSING_IN_QB
elif QB deposit not matched to any processor record:
    flag as UNMATCHED_DEPOSIT (may be ACH, check, or other income)
```